**We have a private Slack channel. I heard an admin can now put a Claude Tag spend limit on it. True?**

True, according to the Claude Code 2.1.286 changelog. It records that Claude Tag's spend limits page in admin settings gained an Add channel button. With that button, a spend limit can be set on any channel, including a private one. The channel can be identified in either of two ways: by its channel ID or by its Slack link. For your private channel, open the spend limits page in admin settings, use Add channel, and supply one of those two.